A community radio station already runs agent sessions from a Python backend. Now the developer wants the weekly playlist report checked against written criteria and revised automatically, and she assumes this extra capability must be switched on with its own request header.

No such step exists. The capability is an outcome in Claude Managed Agents: a `user.define_outcome` event that gives the agent a task and a rubric for a separate grader. Managed Agents is in beta, and the SDK sets the `managed-agents-2026-04-01` beta header automatically on all `client.beta.sessions.*` calls. Outcomes require no additional header, so this call is complete as written:

```python
client.beta.sessions.events.send(
    session_id=session.id,
    events=[{
        "type": "user.define_outcome",
        "description": "Compile the weekly playlist report",
        "rubric": {"type": "text", "content": RUBRIC_MD},
    }],
)
```

The same automatic header covers `client.beta.sessions.create`.